The plugin-settings skill, which belongs to the plugin-dev plugin in anthropics/claude-plugins-official, says to always add two patterns to `.gitignore` for Claude Code plugin settings. One covers the `.local.md` files in the `.claude/` directory and the other covers `.local.json` files there. The skill also tells plugin authors to document this step in the plugin's README.

```gitignore
.claude/*.local.md
.claude/*.local.json
```